To stay on an on-disk profile after upgrading the Python `anthropic` SDK to v2, check whether workload identity federation variables are also set. They now take priority over the active profile when no credential is passed in code. Python v1 preferred the profile if an `active_config` file existed or `ANTHROPIC_CONFIG_DIR` was set, and TypeScript v0 also put it first until v1 changed the order. The Python fix is to name the profile in `ANTHROPIC_PROFILE`, which is checked before the federation variables.